An escape-room company's hint bot has an internal review page that fetches a flagged conversation only when a reviewer clicks on it. The developer figured the text would stay available for as long as Anthropic was waiting for an answer.

Lazy loading is the wrong design for the Safety Cases API, a beta part of the Compliance API. A Safety Case, which Anthropic sends for the team to investigate, lists flagged messages in `transcripts`, and those messages expire on their own clock. Each read reports the expiry in `content_expires_at`, which is at most 28 days after the message's own `created_at`. An open Safety Case doesn't push that time back, and a message can stop being readable even earlier.

The developer moves the fetch into the job that discovers new Safety Cases, so that it reads and saves every listed message on arrival. The review page then loads the saved copy.